**AWS credentials for scribe batch jobs without pre-signed access**

Batch jobs that use S3 storage in the Zoom plugin's scribe skill need AWS credentials when pre-signed access is not in use. These can be IAM credentials or temporary credentials issued by STS, according to the skill's environment-variable reference in the partner-built Zoom plugin (anthropics/knowledge-work-plugins on GitHub). In that case the developer sets `AWS_ACCESS_KEY_ID` and `AWS_SECRET_ACCESS_KEY`. A third value, the temporary credential token, is often required for batch as well, and its variable is `AWS_SESSION_TOKEN`.